A matter that does not appear in the matter log leaves nothing to close. Either its slug was given incorrectly, or it never went through `/litigation-legal:matter-intake`, in which case there is "no row to update and no file structure to close." Claude is accordingly instructed to check `_log.yaml` for the slug before closing and to refuse with that explanation when it is absent. This check cannot be bypassed, and it is the conflicts gate of the matter-close skill in the litigation-legal plugin of Anthropic's claude-for-legal repository.